A software team lead at a logistics company complains that his developers keep picking a model in the Claude Code terminal, only to have the request fail. The company's Claude Enterprise admin recently limited which models and effort levels the engineering role may use.

The cause is an old client. Claude Enterprise enforces model access and effort restrictions in Claude Code from CLI 2.1.199 onward. Earlier CLI versions still list the restricted options, but any request that uses them is rejected. Updating the developers to CLI 2.1.199 or later lines the picker up with what they are allowed to run.

The same restrictions are enforced across most Claude products, including chat on web, desktop and mobile, and Claude Cowork. Claude in Chrome and Claude Security don't support them yet, so the admin shouldn't count on these limits there.